**Q: We're a small nonprofit and we work closely with our county. A grant says "Eligible applicants are units of local government." Since we partner with one, we can apply, right?**

Not on that wording. The grant-rfp-writer skill in Anthropic's Small Business plugin has a go/no-go reference, a checklist for deciding whether to bid, and it uses this exact sentence as its example. It says to read a solicitation's eligibility section literally, and that "Eligible applicants are units of local government" excludes the nonprofit that partners with one.

Working with the county is still an option. The reference allows that partnering is sometimes the answer, but it describes that route as a different bid with a different lead, not the same application with the nonprofit in front.